**Q: Is `/tmp` a fine place for the agent's intermediate results? Jobs can run long. Self-hosted Claude Managed Agents on Kubernetes.**

Use `/workspace` for anything the agent will need later. On Kubernetes and Docker Compose, a sandbox stops after about 1 hour, even mid-turn, and the turn moves to a new sandbox. Files in `/tmp` are lost in that move.

Files in `/workspace` are kept, including whatever the interrupted tool call left behind, so the agent may find output from a command that never finished. Two other things don't survive: changes to memory stores that weren't yet saved are lost, and background commands are not restarted. If the agent relies on a background process, it has to be started again.